**Finding details about a running agent in Managed Agents**

Whether an agent instance is `idle`, `running`, `rescheduling` or `terminated` is reported in `status`. Its environment appears in `environment_id`, its configuration in `agent`, and attached files, repos and memory stores in `resources`. Consumption sits in `usage`, timing in `stats`, custom pairs in `metadata`, and a spend cap set at creation in `budget`. ISO 8601 times come as `created_at`, `updated_at` and the nullable `archived_at`, while `id` and `title` identify it. Claude Managed Agents returns all of this in the session object, whose `type` is always `"session"`.